**Telling apart HTTP 400 responses from a Claude API file upload**

A status of 400 from `POST /v1/files` (Upload File) in the Claude API does not say by itself what went wrong, because five endpoint-specific errors share that status. They are `storage_quota_exceeded`, `organization_on_hold`, `cmek_key_network_blocked`, `cmek_key_disabled` and `claude_code_key_creator_not_member`. Client code distinguishes them by reading the response body at the path `error.details.error_code`. Error handling should also allow for the general HTTP errors of the API, which any method can return.